Belvo MCP is a connector that lets Claude use a person's own financial information, and Belvo's listing sets out what its access does and does not include. According to the listing, Belvo reads the user's data and can refresh the user's connections, meaning the links to their data sources. The listing also says that Belvo never moves money and never changes the user's accounts. It presents these limits under the label "Secure access."